A London solicitor finds that papers handed over by the other side in one lawsuit would help with a separate claim for the same client. He wants to feed them into a chart for the second case.

The `/claim-chart` skill, part of the litigation-legal plugin in Anthropic's repository anthropics/claude-for-legal, describes the rule for England & Wales under CPR 31.22. According to the skill, documents obtained through disclosure are subject to the implied undertaking: they may be used only for the purpose of the proceedings in which they were disclosed. It lists three exceptions:

- the court grants permission
- the disclosing party consents
- the document has been read in open court

The skill states that using such documents for a different matter, a different claim, or a commercial purpose without permission is a contempt. It tells Claude to flag the use if the solicitor cannot confirm it is permitted.